**My dashboard marks a key healthy whenever the region is `active` and `error` is `null`. Safe assumption?**

No. In Google-managed project data controls (the Claude API beta for Claude on Google Cloud's Agent Platform), an `active` customer-managed key region uses `error` to report why Google Cloud KMS refused the region's most recent use of the key. A `null` only tells you that the region has no refusal to report. It is not proof that the key works.

Two RFC 3339 timestamps add context. `last_checked_at` records the last time the region got a successful answer from Google Cloud KMS for the key, and it is `null` when there is none to report. `validated_at` records when the status last turned `active`.